**Q: Where do the Client ID and secret for OIDC in Claude for Government come from? And can I look the secret up there later if I need it?**

Both values come from your identity provider, after you register Claude for Government as an application there. **Client ID** is the application ID the provider assigned at registration, and **Client secret** is the secret the provider generated for that application. A tenant administrator enters them in the OIDC section of the Identity and access page.

You can't read the secret back from Claude for Government. It is stored securely and never shown again after you save. Saving also applies the configuration immediately to everyone and replaces any SAML connection.